Five minutes is the cache lifetime, or TTL (time to live), that Anthropic assumes in the prompt caching prices it shows on claude.com/pricing. Anyone reading those Claude prices should take them as applying to that 5-minute duration. Anthropic describes extended prompt caching separately and directs readers there to learn about it.